About $0.74 a pull request was added when Claude Code checked commands with its own classifier in auto mode, whereas the same check costs nothing when the server performs it. The authors of the claude-quickstarts pull request review crew reported this alongside a single auto-mode run of their default setup, recorded in `results/auto_run.json`. That run matched the crew's main benchmark results, which had been collected in dontAsk mode.